An application may need Claude to answer questions drawn from many files, or from one enormous file, while keeping its attention on the material that matters. Cutting the documents into pieces and passing along only the pertinent ones achieves both goals: the approach extends from a single file to entire collections, and Claude sees just the most relevant content. The name for this method is Retrieval Augmented Generation (RAG).